The joint system card for Claude Fable 5.1 and Claude Mythos 5.1 holds more than safety evaluations. It also records the deployment decisions for both models. Anthropic hosts it at https://www.anthropic.com/claude-fable-5-1-mythos-5-1-system-card. The two models have the same capabilities, specifications and pricing, and they differ in access: Claude Mythos 5.1 is limited to organizations verified through Anthropic's verification programs, such as the Cyber Verification Program.